**Token refresh failed on an MCP credential. How do I see why?**

Run the validation call for that credential. Claude Managed Agents (beta) provides one for `mcp_oauth` credentials, the OAuth credentials for MCP servers that you keep in a vault: `POST /v1/vaults/{vault_id}/credentials/{credential_id}/mcp_oauth_validate`. With the Python SDK it looks like this:

```python
validation = client.beta.vaults.credentials.mcp_oauth_validate(
    credential.id,
    vault_id=vault.id,
)
print(validation.status)  # "valid", "invalid", or "unknown"
```

The TypeScript method is `client.beta.vaults.credentials.mcpOAuthValidate(...)`. Read the top-level `status` first, because the right response depends on the type of error: `valid` needs nothing, `invalid` calls for the end user to re-authorize, and `unknown` means wait and retry. A `vault_credential.refresh_failed` webhook event is a natural trigger for making this call.